**Why an idle customer is absent from a per-profile report**

A customer who sent nothing during the chosen period has no row when usage is listed per user profile, because rows exist only for profiles with usage in the time range. This matters to apps on Linked billing (Claude Platform OAuth, in beta) that compare the report with their customer list. The one-row-per-profile report comes from the usage or cost endpoint of the Usage and Cost Analytics API, with `user_profile_id` as the only grouping and no `time_bucket_width`.